**Progressively simpler retries after a failed credit attempt**

Moving to simpler retries, step by step, is how an application on the Claude API continues once its credit token has been rejected. While doing so, the application should make sure that server tools do not run a second time. This stepping-down behavior responds to one specific event: the API's rejection of the credit token on a retry. Claude Platform's name for the situation is a rejected fallback credit retry.